A new infrastructure hire at an online retailer finds that the deploy pipeline calls Claude with no credential stored in its settings. All she sees is an identity token from the company's own identity provider, and she asks what turns it into access.

A federation rule does. In the Claude API's beta organization endpoints it appears as the `BetaFederationRule` object, an authorization rule binding an external OIDC identity to Anthropic. When the pipeline exchanges its token, the rule evaluates its match conditions and mints an OAuth access token for the resolved target, such as a service account. That token is scoped to a single workspace where the rule is enabled.

If the pipeline is later retired, `POST /v1/organizations/federation_rules/{federation_rule_id}/archive`, called with an `org:admin` OAuth token, stops exchange through the rule immediately. Tokens minted earlier last until they expire.